**Deleted at 28 days, gone for good at least a day later**

An object that passes 28 days of age is deleted, and permanent removal follows no sooner than one day afterward. That is the timeline for every object of Sealed Safety Data in a customer-owned Google Cloud Storage bucket under Enterprise Frontier Safeguards, which is in beta. Age is counted per object, and the second interval is a minimum. What enforces the schedule is the set of lifecycle rules on the bucket itself.